**One URL, entered in two places**

`https://api.anthropic.com` is typed twice when federating Okta to the Claude API through Workload Identity Federation. The first entry is in Okta, as the audience of the custom authorization server, so that access tokens carry it as their `aud` claim. The second is in the Anthropic federation rule, where it ensures that a token issued for some other audience is refused. In the rule, the value belongs in the `match` block under `audience`.